Tool search on Claude Platform comes as a built-in server-side tool, meaning the Claude API itself runs the search over the tool definitions in a request. Its two variants are `tool_search_tool_regex_20251119` and `tool_search_tool_bm25_20251119`, both available on Claude 4.5 and later models. The built-in tool is not the only route: a developer can also implement a custom tool search that runs client-side.